A workshop facilitator tells Tomás, the developer of her Windows video app, about two gaps. The list of who is in each small group goes stale, and her "five minutes left" announcement from the main room never shows up for the groups.

Each gap matches a callback on `IZoomVideoSDKDelegate`, the event interface of the Zoom Video SDK for Windows, where breakout rooms are called subsessions. `onSubSessionUsersUpdate` is called when subsession users are updated and receives an `ISubSessionKit*`. `onBroadcastMessageFromMainSession` is called when a broadcast message arrives from the main session, and it passes the message and a user name as `const zchar_t*` values.

```cpp
void onSubSessionUsersUpdate(ISubSessionKit* pSubSessionKit) override {
    // Called when subsession users are updated
}

void onBroadcastMessageFromMainSession(const zchar_t* sMessage,
                                       const zchar_t* sUserName) override {
    // Called when receiving broadcast message from main session
}
```

Tomás refreshes the group list in the first method and displays `sMessage` with `sUserName` in the second.